The `system` list holds the cached content in this Python example of prompt caching with Claude's Message Batches API. Both requests use two blocks: a short instruction, then the novel marked with `cache_control`. Only the user message changes.

```python
import anthropic
from anthropic.types.message_create_params import MessageCreateParamsNonStreaming
from anthropic.types.messages.batch_create_params import Request

client = anthropic.Anthropic()

system = [
    {
        "type": "text",
        "text": "You are an AI assistant tasked with analyzing literary works. Your goal is to provide insightful commentary on themes, characters, and writing style.\n",
    },
    {
        "type": "text",
        "text": "<the entire contents of Pride and Prejudice>",
        "cache_control": {"type": "ephemeral"},
    },
]

message_batch = client.messages.batches.create(
    requests=[
        Request(
            custom_id="my-first-request",
            params=MessageCreateParamsNonStreaming(
                model="claude-opus-5-6",
                max_tokens=1024,
                system=system,
                messages=[
                    {
                        "role": "user",
                        "content": "Analyze the major themes in Pride and Prejudice.",
                    }
                ],
            ),
        ),
        Request(
            custom_id="my-second-request",
            params=MessageCreateParamsNonStreaming(
                model="claude-opus-5-6",
                max_tokens=1024,
                system=system,
                messages=[
                    {
                        "role": "user",
                        "content": "Write a summary of Pride and Prejudice.",
                    }
                ],
            ),
        ),
    ]
)
```